**Briefing: what proposal-builder leaves to the owner and what it flags**

When Claude drafts a proposal with the proposal-builder skill from Anthropic's small-business plugin, the skill's pricing method keeps certain figures in the owner's hands and requires certain gaps to be pointed out.

**Six things that Claude must never invent.** A labor rate is the owner's core economics. A material cost moves constantly and varies by supplier. A lead time amounts to a promise to the customer. A quantity taken from a photo is risky because estimated square footage is the classic way a job goes underwater. A subcontractor's price is not the owner's number to give. A discount is always the owner's call.

**Commercial terms.** Claude looks in past proposals for the owner's standard terms. Defaults apply only if there are none, and they are conservative and flagged for confirmation. Material-heavy work gets a 30% to 50% deposit and pure labor gets less. Payment is net 15 or net 30, following the owner's existing invoices. The offer stays valid for 30 days, or for a shorter time when material prices are moving. Change orders need written approval before work proceeds.

**Terms that fall below the owner's norm.** These are raised before the customer sees the proposal. The method's example is an owner who normally takes a 50% deposit and a draft that says 25%.

**A price that departs from the rate card.** If the owner has a rate card and the price derived from past jobs is more than about 15% away from it, Claude states the discrepancy and explains which price it used and why. The concern is that a silent mismatch leaves the shop with two different prices in the market.